Tools produced by `mcpTools()`, the beta converter for Model Context Protocol (MCP) tools in the Anthropic TypeScript SDK, handle unsupported output differently from two other MCP helpers. `mcpMessages()` and `mcpResourceToContent()` throw `UnsupportedMCPValueError` when the Claude API doesn't support a value. When a converted tool returns such a value, for example a resource link or an unsupported MIME type, `anthropic.beta.messages.toolRunner()` instead sends Claude a tool result carrying `is_error: true`.